A retired teacher who volunteers as a choir secretary wants help tidying Gmail, but he assumes he would have to describe where every button sits and what each one does. Writing those directions looks slower than doing the cleanup.

With Claude in Chrome, the browser extension for paid plan users on Chrome, he can leave those directions out. Claude sees the browser and recognizes the interface the way a person does, through buttons, forms, navigation menus and content areas. It also understands what the controls do. It knows that "Archive" in Gmail removes emails from the inbox, that "Share" in documents grants others access, and that a form field labeled "Email" expects an email address.

He can simply state the outcome: "Archive emails from these three senders and tell me what you archived."